Every developer at Farid's company signs in through a Claude apps gateway, so he is puzzled by a few Claude Code startup events with a user ID that matches nobody. His plugin report, which filters on gateway identity, also misses some launches.

Claude Code's OpenTelemetry events logged before a developer signs in don't carry the gateway identity. When Claude Code opens a session signed out of the gateway, for example after the gateway ends the sign-in, the startup events logged before sign-in carry the anonymous `user.id` and no `identity.source` attribute. These events include `managed_settings_resolved`, `plugin_loaded` and `mcp_server_connection`.

Signed-in exports carry `identity.source: gateway-oidc` and the identity provider's subject as `user.id`. A filter on that value therefore drops the startup events logged before sign-in, so Farid should remove it from reports that need to count them.